**Q: How long is Teaching AI Fluency on Claude Academy, and do I get anything at the end?**

Plan on 4.5 hours. Teaching AI Fluency, the Claude Academy course that prepares academic faculty and instructional designers to teach and assess AI fluency, lists that as its length, and it includes 1 quiz. Once you finish the course, you have the opportunity to take a final assessment and earn a completion badge. The final assessment comes after the lessons, so work through the course material first and take the assessment when you are done.